**Do I have to track content block positions myself for live previews?**

*I'm new to Claude Managed Agents and want to show the agent's reply as it's written. The deltas have an `index` field. Is tracking it my job?*

Not if you use the SDK helper. Event deltas, part of the Managed Agents beta, preview a message with one `event_start` followed by `event_delta` events. Each delta carries a text fragment, and its `delta.index` names the content block that the fragment extends. Every SDK that supports event deltas ships an accumulator helper that does this `index` bookkeeping (`Index` in C# and Go) for you. When you need custom bookkeeping, a manual pattern works in any language: hold preview text in a temporary map keyed by `(event_id, index)`.